`tags.claude_project[<tag key>]` is the pattern of the group-by value that splits a Usage and Cost Analytics API report by project tag, a label on a claude.ai project. Keep `claude_project` exactly as written and replace only the bracketed part. The tag key comes from the tag's name on the tags page under Organization settings in claude.ai: lowercase it and turn each space into an underscore. For the tag Cost code, the Python SDK argument is:

```python
group_by=["tags.claude_project[cost_code]"]
```

This reporting is in beta and available only to Claude Enterprise organizations.